A sheet-music publisher has two agents running on its own hardware. The transposition agent should never go online, and the composer-biography agent should read the web but skip a couple of unreliable fan sites. The developer went looking for a network setting on the sandbox and found none.

On Claude Managed Agents (beta), the control is in the agent toolset, per tool. It covers `web_search` and `web_fetch` in both environment types, self-hosted included. For the transposition agent, `enabled: false` on each of the two tools turns them off. For the biography agent, `blocked_domains` restricts a tool by listing the fan sites, and `allowed_domains` is the alternative when only a set of approved domains should be used.

The toolset matters here because a self-hosted environment does not limit these tools itself, and `networking` does not apply to it.